**Q: Rust MCP tool signature with `rmcp`: what does it look like?**

In the Rust weather server from the Model Context Protocol (MCP) tutorial (revision 2026-07-28), a tool has three parts. The `#[tool]` attribute holds the description and the output schema, which describes the shape of the tool's structured content. The input arrives wrapped in `Parameters<...>`. The return type is `Result<CallToolResult, ErrorData>`.

```rust
#[derive(serde::Deserialize, JsonSchema)]
pub struct MCPForecastRequest {
    /// Latitude of the location.
    latitude: f32,
    /// Longitude of the location.
    longitude: f32,
}

// inside the #[tool_router(router = tool_router)] impl block
#[tool(
    description = "Get weather forecast for a location.",
    output_schema = schema_for_output::<Forecast>()
)]
async fn get_forecast(
    &self,
    Parameters(MCPForecastRequest { latitude, longitude }): Parameters<MCPForecastRequest>,
) -> Result<CallToolResult, ErrorData> {
    // ...
}
```

`Forecast` is the server's own struct, which derives `Serialize` and `JsonSchema`. Destructuring in the argument gives the body `latitude` and `longitude` directly.